`budget_tokens`, the thinking budget field inside the Claude API's `thinking` parameter, has a different status by model. It is removed on Fable / Mythos 5, 5.1 and 5.2, on Opus 4.7+ and on Sonnet 5+, where sending it returns a 400. On Opus 4.6 and Sonnet 4.6 it is deprecated. All of these models should use adaptive thinking, written in the Ruby SDK as an argument to `client.messages.create`:

```ruby
thinking: { type: "adaptive" }
```